**Is it safe to upgrade the PHP SDK to 1.x if we're on Bedrock?**

*Newer is better, so I was about to move `anthropic-ai/sdk` past 1.0. Our Bedrock workload runs a model from before Claude 4.7. Any reason to hold off?*

Hold off. From 1.0.0 onward, the Anthropic PHP SDK sends API version `2026-10-21` with its requests, and Amazon Bedrock accepts that version only for Claude 4.7 and later. A model older than Claude 4.7 falls outside that range, so your workload needs the 0.x line of the SDK. Pin it with Composer:

```bash
composer require "anthropic-ai/sdk:^0.61"
```

The deciding factor is the model's age on Bedrock. Once the workload moves to Claude 4.7 or a later model that the Bedrock client offers, Bedrock accepts the API version that 1.0.0 and later send, and this reason for the pin goes away.